**Q: When we offboard someone, how does Claude's enterprise-managed authorization help stop an old token from keeping their connectors alive?**

It makes short access token lifetimes practical. Under enterprise-managed authorization, access to Claude's MCP (Model Context Protocol) connectors is checked with the organization's identity provider (IdP). According to Anthropic, that check is frictionless, so admins can shorten access token lifetimes without impacting productivity. When a person is deprovisioned, their connector access then expires fast instead of lingering on an old token. Shortening the lifetime is something admins can choose to do, and the fast expiry follows from that choice.